**When is it safe to delete the old MCP tunnel connect token Secret?**

*Helm, Claude Enterprise MCP tunnel, self-stored token. Switched Secrets after a leak. Delete the old one now?*

Verify first. This prints the connect token Secret that each pod reads:

```bash
kubectl -n mcp-tunnel get pods -l app.kubernetes.io/instance=mcp-tunnel,app.kubernetes.io/component=gateway \
  -o jsonpath='{..env[?(@.name=="TUNNEL_TOKEN")].valueFrom.secretKeyRef.name}'
```

Go ahead only when the output holds the new name and no other. Then delete the Secret whose name you recorded from `tunnel.connectTokenSecret` before the switch. Keep the Secret called `mcp-tunnel`. For an install with another install name, substitute that name for `mcp-tunnel` throughout, in both the command and the Secret to keep.